A paralegal supporting an employment team has several open investigations. His supervising attorney asks him to get a memo started on one of them and to refresh the memo on another. He wonders whether those are two different commands and how to say which investigation he means.

In the `employment-legal` plugin from Anthropic's claude-for-legal repository, one command covers both requests. The investigation-memo skill takes the matter name as its argument:

```
/employment-legal:investigation-memo [matter name]
```

He replaces `[matter name]` with the name of the investigation. For the matter that has no memo yet, the skill drafts the first cut from the investigation log. For the matter that already has one, the identical command updates the existing memo. He has no second command to learn, and both results go to the attorney as drafts for review.